Two colleagues at a subtitle-translation company can't see why their test script works with one Claude model and fails with another. The API key, prompt and workspace are the same. The failing call to the Claude API comes back as a 400 `invalid_request_error`:

```text
In order to access this model, your organization or workspace must have data retention enabled.
```

Editing the prompt won't resolve this. Some Claude models require 30-day data retention. The company has a legacy zero data retention (Legacy ZDR) arrangement, and the error appears when that arrangement doesn't cover the model being called.

To use the model with retention, they can call it from a workspace with 30-day retention enabled, a setting that covers that workspace's requests to every model. For Claude Mythos models, the same condition is reported as a 404 `not_found_error` instead.